**Reply to a teammate: "Will trying EFS break our current API keys?"**

Hi Marta,

No, provided we try it in a new workspace. On Claude Platform, creating a workspace changes nothing about the ones we already have, and their Developer API keys stay as they are.

Some background first. Enterprise Frontier Safeguards (EFS) is Anthropic's beta Zero Data Retention offering for eligible organizations using Claude's most capable models, Claude Fable 5.2 for example. It writes Sealed Safety Data (encrypted prompts, responses, and model reasoning) to a bucket that we own.

You suggested configuring our shared workspace for EFS and trusting that the search-summary job would be left out, since its model has no retention requirement. That wouldn't work. After EFS takes effect in a workspace, it covers requests to every model there, and models that don't require data retention get no exemption.

Separate workspaces are the way to put just some traffic on EFS. Here is what I propose:

- We add a workspace and configure it for EFS.
- The prototype sends that workspace's Developer API key or workspace ID, which is what determines the workspace a request uses.
- The search-summary job keeps its present key, so its requests continue to use the shared workspace.

Two limits apply to the prototype. EFS covers Messages API requests, but not data that platform features store for themselves, such as Files API uploads or Batch API results. And EFS is neither HIPAA-eligible nor covered under a Business Associate Agreement, so no protected health information may be sent to that workspace.

EFS doesn't alter model behavior, API pricing, or rate limits. Our cloud provider will bill us for the bucket as usual.

Jonas